A developer building a math tutoring app gets a mix of questions. Some ask for the definition of a prime number, and others ask for a multi-step proof. She has started writing a keyword filter to guess which questions deserve careful reasoning, and she would prefer the model to make that call.

Adaptive thinking in the Claude API's Messages API fits this goal. Thinking is reasoning that Claude does apart from its answer text, and it can help with very hard tasks. In adaptive mode, Claude determines when to think and how much. She requests it with `thinking: {"type": "adaptive"}`, shown here in the Python SDK with Claude Opus 5.6:

```python
import anthropic

client = anthropic.Anthropic()

response = client.messages.create(
    model="claude-opus-5-6",
    max_tokens=16000,
    thinking={"type": "adaptive"},
    messages=[{"role": "user", "content": "Prove that there is no largest prime."}],
)
```

The same setting goes on every request, easy or hard, so her filter has no job left.